**A tutoring app that looks frozen**

Students using Marcus's chemistry tutoring app stare at an empty bubble until the whole answer lands. He has been hiding the wait behind an animated spinner.

His tutor runs on Managed Agents on Amazon Bedrock, and the Stream Events endpoint of the beta Claude API can send previews. With the optional `event_deltas[]` query parameter set, the connection also receives streaming deltas, named `event_start` and `event_delta`, while an event is being produced and before the event itself arrives. The parameter accepts `agent.message` and `agent.thinking`, and it may be repeated to ask for both:

```http
GET /anthropic/v1/sessions/{session_id}/events/stream?event_deltas[]=agent.message&event_deltas[]=agent.thinking
```

Only the requested event types are previewed, so leaving out `agent.thinking` means no thinking previews. Deltas are best-effort, and the final event carries the complete content when it is produced.